**Sorting user profiles by name instead of creation time**

User profiles listed through the Claude API are sorted by creation time unless the request asks otherwise. For a list sorted by name, set the `order_by` query parameter of List User Profiles (`GET /v1/user_profiles`) to `name` in place of its default, `created_at`. Uppercase and lowercase ASCII letters are treated alike in that sort. Unnamed profiles always end up at the bottom, and reversing the direction with the `order` parameter does not move them to the top.

```http
GET /v1/user_profiles?order_by=name&order=asc
```